**Diagnosing wrong or missing stubs in a mod test**

Two stub mistakes have their own error messages in Claude Code mod tests. If a stub for a mods API call returns a bare value, say `7` where `{ value: 7 }` was needed, the test fails with `returned neither { value } nor { deny }`. If the mod makes a call that no stub covers, the error reads `no implementation for` followed by the call's name. When a test run by `claude plugin test` fails, look for both messages in the output block titled `the engine reported:`.